**What folder structure should a new Claude Code plugin eval suite use?**

Use the layout that `claude plugin eval init` writes (Claude Code v2.1.269 or later). Each test case gets its own directory under `evals/`:

```text
my-plugin/
├── .claude-plugin/plugin.json
├── skills/...
└── evals/
    └── first-case/
        ├── prompt.md
        ├── graders/
        │   ├── criteria.md
        │   └── skill-fired.md
        └── case.yaml
```

In `prompt.md`, the frontmatter holds the case fields and the body holds the prompt. Each `.md` file in `graders/` defines a pass/fail check, with its type and options in the frontmatter and the rubric or pattern in the body. The `case.yaml` file is optional in this layout and is used only for `context.*` fields.